Suppose an SQL injection flaw sits behind a login and reveals nothing more than a few non-sensitive fields. Its impact is limited, since only a small amount of non-sensitive data is at stake, and a single realistic precondition, the login, stands in the attacker's way. In Claude Security, which Enterprise plan users can access in beta, that combination corresponds to the Medium severity level.